An accountant asking what Anthropic billed for a past month should be given the invoice, not an analytics query. Cost data in Claude Platform's beta Usage and Cost Analytics API can change even after a month closes, and credits are not deducted from it. What `/v1/organizations/analytics/cost` does provide is a discounted figure and a list-price figure for each row, both as decimal strings in cents. They are named `amount` and `list_amount` respectively.